**404 `not_found_error` as a model access signal**

HTTP 404 with the error type `not_found_error` is the response that Claude Models on Google Cloud (Anthropic managed) gives when the requested model is outside your Anthropic organization's access. The organization in question is the one that setup created for your Google Cloud project. A missing IAM permission produces something different: Google Cloud answers that case with an HTTP 403 error.